Wedia's digital asset management platform uses Claude in Amazon Bedrock to describe images with the domain-specific detail that clients need. Anthropic's case study gives automotive clients as the example: the description goes beyond identifying a truck and specifies its model, color, features and positioning. Wedia CTO Olivier Grenet recalled customers saying, "Great, you're telling me there are trucks in my images. I produce trucks, I'm aware of that. What interests me are the details like models, colors, and positioning."